If a team's code creates a batch and two files through requests to Claude, where do they end up? In a Claude Console organization, the kind for building with the Claude API, the location follows the request. No request spans more than one of the organization's divisions, and its files and batches remain in the one where it ran. That division is called a workspace.